A local session's `tags` object in the Claude Compliance API (Claude Enterprise organizations only) reflects the tags sent with the session's latest retained Claude API call. Local sessions run on users' machines, and an edit to a tag shows up only once the session makes its next call. The value is `{}` in cases such as these:

- The latest call carried no tags, or it was made in a claude.ai project.
- The organization isn't eligible for tags.
- The organization uses a customer-managed encryption key.